A product designer knows how her company's AI assistant should split up its work, but every change has to wait for an engineer to code it. At Pendo, people in her role make those definitions themselves. Chief AI Officer Zain Lakhani said the sub-agent architecture of Claude Managed Agents lets Pendo define agents in plain language. Other frameworks Pendo tried required writing a ton of code and constructing one's own graphs and nodes. With Claude, he said, Pendo's designers and PMs are the ones defining the sub-agents and how the intelligence should work, and they do not need to be engineers to do it. He listed this among the things that made Pendo confident in using Managed Agents for Novus.